An architect's assistant stores project files on the office file server. He asks Claude Code to publish one of them as an artifact, a page published from the session, and the request is refused.

The location of the file is the cause. Claude Code 2.1.284 changed artifact publishing to refuse a file on a network share. Two forms count as a network share: a `\\host\share` path and a `/net` automount.

There is one exception. Publishing is allowed when the file is on a mapped network drive that was added with `--add-dir`. Both parts are required: the share has to be mapped as a drive, and that drive has to be added with the flag. He maps the office share, adds it using `--add-dir`, and publishes the file from the mapped drive.